Enterprise Frontier Safeguards onboarding is separate from the Claude Platform path in which a vendor's customers (end customers) apply to Anthropic for zero data retention (ZDR). An end customer wanting both gets ZDR through the application path and is onboarded to Enterprise Frontier Safeguards through its own process. Other cases diverge as well. A vendor that checks and marks end customers' eligibility itself takes a different route, while vendors on a cloud platform, or whose end users can't direct or prompt the model, have separate guidance to consider first.